A colleague shares a blog post describing a meeting-notes agent, and a developer at a co-working space wants to build the same thing. The team also wants the result in git, where changes can be reviewed like any other code.

With Claude Managed Agents (beta), agents, environments and skills can live as version-controlled files. For an agent described on a web page, the steps are to fetch the page, write files under `agents/<agent-name>/`, and sync them:

```
ant apply
```

The command records the agent's ID in `claude-lock.json`, and each run loads that ID and calls `sessions.create()`. From then on, changes are made by editing the file and re-running, because an update made outside the files causes the next `ant apply` to refuse to run. The `ant` CLI also drives the API from the shell, offering `--transform` and `@file` inlining.